A finance manager sees that an AI spreadsheet tool's test score went up after a model upgrade, but a decimal doesn't tell her what changed for simple jobs compared with difficult ones.

Nico Christie of Fundamental Research Labs described the effect of Claude Opus 4.6 on Shortcut, the lab's spreadsheet tool, tier by tier. In Anthropic's case study, Christie said: "It was a step change in improvement. Hard tasks that were impossible became doable. Medium tasks became easy. Easy tasks were just completely saturated. It was a total change, in the same way it was for coding." By Christie's account, Opus 4.6 changed results at all three levels of difficulty. This assessment accompanied a rise in the lab's benchmark score from 7.29 to 8.08 out of 10.